**Q: If I skip one of the preflight questions in the code-modernization plugin, or run it headless, I assume that question just gets dropped from the report?**

No, all five always appear. The `modernize-preflight` command has Claude write each Check 0 question (scope, local build and test, bespoke build infrastructure, prior attempts, off limits) in a section of `PREFLIGHT.md` called **Answers**. When a question has no answer, because you skipped it or because the AskUserQuestion pop-up tool is unavailable, as in a headless run, Claude writes "an open item the human must fill in" beneath it.

Answers you do give are recorded verbatim, and Claude is instructed never to paraphrase away a caveat.